A developer at a fitness tracker company pulls Claude Code usage while colleagues are still working. Worried that new activity will shift rows between pages, she plans to fetch everything twice and compare the two runs.

The Claude Code Analytics API already addresses this through its pagination cursor, the opaque token returned in `next_page`. The cursor encodes where the last record sits, and paging stays stable even when new data arrives. A pagination session also keeps one consistent data boundary, so records are neither skipped nor repeated within it. For the same consistency, responses include only data older than 1 hour.

Her job needs just one pass: request a day with `starting_at`, pass each `next_page` value unchanged as `page`, and stop once `has_more` is `false`. Several rows for the same person are expected, because each record covers one combination of dimension values such as `terminal_type` and `is_remote`.